After turning on `bash` and `text_editor` in a Claude API request, the developer of a game-server admin agent checks the machine. The config file is unchanged and the server never restarted. She had expected Anthropic to perform both steps, since Anthropic named the tools.

`bash`, `text_editor`, `memory`, `computer` and `browser` are Anthropic-schema tools. Anthropic publishes their schemas, and the application handles execution. Shell commands, file edits, scratchpad memory operations, and desktop or browser actions all happen only when the application's code performs them.

The execution model matches that of a user-defined tool. Her agent needs code that reads each `tool_use` block in the response, runs the requested command or applies the requested edit on the game server, and sends the output back in a `tool_result` block. It repeats this while `stop_reason` is `"tool_use"`.